# The `/cd` command in Claude Code

`/cd` moves a running Claude Code session to a new working directory. It was added in version 2.1.169, released June 8, 2026. Its notable property is that the move does not break the prompt cache in the middle of the session, so the session continues in the new directory with its cache intact.